**Q: I estimate jobs and rarely price one tile at a time. Can the Flume plugin for Claude handle a full package of items, or do I have to go product by product?**

You don't have to go one product at a time. The Flume plugin for Claude can price whole spec lists, finish schedules and bid packages. The products it finds and prices are ceramic and porcelain floor and wall tile and vinyl flooring, for projects in the US. An estimator holding a finish schedule that lists several tiles and a vinyl floor can ask Flume to price the schedule as a whole.